**Adding a plugin version and listing versions (Anthropic TypeScript SDK, beta)**

An organization plugin's versions are collected at /v1/organizations/plugins/{plugin_id}/versions. Posting to that path makes a new version, which comes back as a `BetaPluginVersion`. Reading the path with GET yields a `BetaPluginVersionsPageCursor` of the versions. From the Anthropic TypeScript SDK, supply the plugin's ID and a params object to the beta resource `client.beta.organization.plugins.versions`, calling `create` for the new version and `list` for the listing.

```ts
const newVersion = await client.beta.organization.plugins.versions.create(pluginID, { ...params });
const versions = await client.beta.organization.plugins.versions.list(pluginID, { ...params });
```